**`chat_loop` in the Ruby MCP client**

`chat_loop` is the command-line interface of the Ruby client in the Model Context Protocol (MCP) "Build an MCP client" tutorial. It prints "Query: ", reads a line with `$stdin.gets`, and passes it to `process_query`. End of input or `quit` in any letter case stops it, and blank lines are skipped. Each query has its own `rescue`, so a failure is printed and the prompt returns.

```ruby
loop do
  print "\nQuery: "
  line = $stdin.gets
  break if line.nil?

  query = line.chomp.strip
  break if query.downcase == "quit"
  next if query.empty?

  begin
    response = process_query(query)
    puts "\n#{response}"
  rescue => e
    puts "\nError: #{e.message}"
  end
end
```